To prove that a Zapier connection reads a business owner's real records with nothing silently unmapped, Claude is instructed to run a live read and have the owner check the result. Two tools on Zapier's MCP server do the work, in this order: `inspect_zapier_actions`, given the read action's `tool_name`, returns the exact parameter schema, and `execute_zapier_read_action` pulls the data that the owner judges as correct or not. This test on the owner's own use case comes from `use-zapier.md`, which belongs to the build-connector skill in Anthropic's Small Business plugin and treats it as the only such confirmation.